A hobbyist game developer on a Pro plan turned on usage credits and wants to check how much he has spent this month without leaving his terminal. Claude Code's `/usage` command includes a usage-credits row for as long as usage credits are on. On Pro, Max, and Ultra plans, that row gives the current month's spend compared with the monthly spend limit, provided he has set one.

When he first looks, the row says only `Unlimited`, with no dollar amount. That is the expected display for someone without a limit: the spend figure is not shown in that case. After he sets a monthly spend limit, `/usage` shows his spend for the month measured against it.